`history.md` is the per-matter event log that the `/matter-intake` skill of the litigation-legal plugin (anthropics/claude-for-legal) creates at `matters/[slug]/history.md`. It is append-only, with the most recent entry at the top, and the skill seeds it with the intake as entry zero:

```markdown
# History: [Matter Name]

Append-only event log. Most recent at top.

---

## [YYYY-MM-DD] — Matter opened

[Source, who brought it in, initial triage summary, outside counsel assigned, legal hold issued yes/no.]
```